**Q: How do I get a Foundry resource for Claude? A teammate made a Foundry project already, so do I still need to create a resource by hand?**

Not necessarily. Creating a Foundry project also creates a Foundry resource for you, so the project route covers that step. The resource is the container that holds security and billing configuration for Claude in Microsoft Foundry, and your Claude deployments go inside it.

To provision one, open the Foundry portal at https://ai.azure.com/ and either create a new resource or select an existing one. Pay attention to location: the resource should be in an Azure region where the Claude model you want is available. Check that for your teammate's resource before reusing it. Once you have the resource, note its name, which appears in your API endpoint URLs.